**Caffeine: an AI app builder connected to Claude**

Caffeine is an AI app builder that Claude can use through a connector listed in the Claude marketplace, at claude.com/marketplace/plugins/caffeine. Its tagline states the product's purpose in one line: "Describe an app and Caffeine builds, deploys, and hosts it — no servers, no setup."

The workflow begins with a description. A user explains in plain language what software they want, and Claude and Caffeine together build and ship it. What comes out is a complete full-stack web app, hosted in one place. The user has no servers to set up and no databases to set up.

Caffeine calls this on-demand app creation and presents it as a no-code approach to custom software. One message is enough to create an app, and later changes are made just by chatting. The listing names two kinds of beneficiary: the software can be created on demand for a person or for that person's AI agent.

Hosting happens on a specific platform. Every app built with Caffeine is deployed onto the Internet Computer, abbreviated ICP. Caffeine's listing characterizes ICP as a sovereign, serverless cloud that stays under the user's control, and it describes the app builder as a layer that sits on top of this infrastructure. The product therefore has two parts: ICP, where the apps run, and the builder, which turns a plain-language description into one of those apps.